**Q: I'm new to this and want a panel that shows the agent's reasoning as it works. I assume I can read the text off the `agent.thinking` event?**

You can't, because the `agent.thinking` event in Claude Managed Agents carries no text. It is a start-of-work signal, not the reasoning content, and there is no `thinking.text` to display. The assistant-ui quickstart in anthropics/claude-quickstarts (`managed-agents/assistant-ui`) reflects this: its reducer, the function that maps session events to assistant-ui messages, renders an empty reasoning part for the event on purpose. An empty part there is intended and does not mean that data went missing. The quickstart's setup guide advises against wiring a component that displays `thinking.text`.